**Default role for a big rollout: `developer` or `user`?** *Two hundred people, mostly engineers, on self-hosted Claude Managed Agents. `developer` sounds like the natural fit.*

Go with `user` for most of them, whatever their job titles. Both roles have the same access to agents, skills, sessions, vaults, memory stores, and environments. They differ when your server forwards session metadata to other services in request headers or agent tokens.

In that setup, a `developer` may set the forwarded keys to any value, while a `user` who sets one receives a `403` error. The receiving services might rely on those values, so grant `developer` only to the people you trust to choose them, and map everyone else's groups to `user` in the issuer entry's `roles` list.